**Clicks land close to the target but not on it**

Near misses in a Claude computer use integration usually trace back to the target's size or the image. The element may be tiny, a 4K or larger capture may have lost detail when it was shrunk, or a resize may have stretched the picture out of proportion. Resizing with the aspect ratio intact addresses distortion, while a lower-DPI capture or a crop around the area of interest addresses lost detail. To give Claude a full-resolution look at part of the screen, leave the `zoom` member of the `computer_toolset_20260801` toolset turned on and make sure your application implements it.